**Q: Which create-cowork-plugin example uses the most component types, and what's inside it?**

That is the full-featured template in the skill's `example-plugins.md`, part of Anthropic's knowledge-work-plugins repository. The sample plugin is called `engineering-workflow`, and it uses skills, agents, hooks and MCP integration with tool-agnostic connectors. Its three skills are `team-processes` (which has `references/workflow-guide.md`), `standup-prep` and `create-ticket`. Beyond the manifest, skills and README, it adds `agents/ticket-analyzer.md`, `hooks/hooks.json`, `.mcp.json` and `CONNECTORS.md`.

```
engineering-workflow/
├── .claude-plugin/
│   └── plugin.json
├── skills/
│   ├── team-processes/
│   │   ├── SKILL.md
│   │   └── references/
│   │       └── workflow-guide.md
│   ├── standup-prep/
│   │   └── SKILL.md
│   └── create-ticket/
│       └── SKILL.md
├── agents/
│   └── ticket-analyzer.md
├── hooks/
│   └── hooks.json
├── .mcp.json
├── CONNECTORS.md
└── README.md
```

The manifest describes the plugin as "Streamline engineering workflows: standup prep, ticket management, and code quality".